**Q: If I set `thinking_effort` to `None` in commerce-agents, `claude-sonnet-5-5` stops thinking entirely. Yes?**

No. In Anthropic's commerce-agents repository, a `thinking_effort` of `None` turns thinking off, and a model older than 4.6 needs that setting. The 5.5 models, including the shopping default `claude-sonnet-5-5` and the merchant default `claude-opus-5-5`, always think, so with `None` they run at `low` effort instead.

The effort value reaches each path differently. The Agent SDK runtimes pass it as `options.effort`. The manifests carry it as `model.effort`, because a bare model id runs at the platform's default effort rather than the one in the role config.